**A winning edit in a forbidden place**

Imagine a user who asks for a better eval score on a Claude-powered app and says at the outset that the `summarize` tool description must stay as it is. Several rounds later, rewording that description looks as if it would fix many failing cases. Even if the eval confirmed the gain, the edit would not qualify as progress, because stated constraints take priority over the number. In eval hill-climbing, making such a change is the mistake known as editing off-limits content.